The `claude-api` skill in Claude Code contains examples for Managed Agents, and version 2.1.290 revised them in two ways. The examples now turn off the web tools unless the agent needs them. They also use the `auto` permission policy. Both revisions apply to the skill's Managed Agents examples, and they appear as a single entry in the Claude Code changelog.